**`additionalRedirectReferrerHosts` in `inferenceVertexWorkforceOidc`**

`additionalRedirectReferrerHosts` is a string attribute of `inferenceVertexWorkforceOidc` in Claude Desktop on 3P with Google Cloud's Agent Platform (formerly Vertex AI). It lists hostnames, separated by spaces, that the app also accepts as the referrer of the Workforce Identity sign-in callback, in addition to the host of the authorization URL. When a callback is refused because of its referrer, the app log names the rejected host, and that hostname is the one to add here.